A sports-statistics company tests a prompt against Claude Opus 5.6 with a Developer API key, and it works. Sent from the company's iPad app, which authenticates with App Attest (keyless access to the Claude API for genuine iOS and macOS installations), the same prompt returns a 400 error.

The cause is the organization's legacy zero data retention (Legacy ZDR). Claude Opus 5.6, like Claude Fable 5.2, is a Covered Model and requires 30-day data retention. Under Legacy ZDR, an App Attest app's requests to Covered Models return a 400 error, even if Developer API keys can call those models with Legacy ZDR.

Enabling 30-day retention for the app's workspace allows the app's requests. The setting reaches further than the app: it also covers that workspace's Developer API key requests. App Attest runs through the beta Claude for Foundation Models Swift package, which requires the OS 27 betas.